# Worked example: preparing a repository for Claude Code cloud sessions

Priya uses Claude Code on her laptop and wants to run cloud sessions, which her Team plan includes, on one repository in an Anthropic-hosted environment. She lists what her local workflow depends on.

**Project instructions.** `CLAUDE.md` and `.claude/rules/` are already committed. They are part of the clone that the session starts from, so she changes nothing.

**A skill, an agent and a command.** The skill is in the repo's `.claude/skills/` and comes along with the clone. The agent is in `~/.claude/agents/` and the command in `~/.claude/commands/`, both on her machine only. She commits them to the repo's `.claude/agents/` and `.claude/commands/`. She notes one limit: a cloud thread in a project can skip skills, agents and commands, and PR Steward sessions and Approvals classifier runs also load less repository configuration.

**An MCP server.** She had added it with plain `claude mcp add`, which uses the default local scope. That scope, like the user scope, records the server in `~/.claude.json` on her laptop, out of a cloud session's reach. From the repository root she adds it again with `claude mcp add --scope project`, which writes `.mcp.json`, and she commits that file.

**AWS access.** Locally she signs in with AWS SSO. This part has no equivalent: interactive authentication isn't supported, because SSO relies on a browser-based login that can't run in a cloud session.

Of the four items, one needed no work, two needed commits, and one is unavailable.